Screenshots, chat messages and a spreadsheet are all that remain of a speed effort on an employee-onboarding assistant built on the Claude API. The developer must turn them into something a manager can read, and a result with tables belongs in a report file. A latency report keeps this section order, with the rest flexible:

1. **Today's speed**, from logs, or "not measured yet".
2. **Results**.
3. **What was assumed**: scope, the wait and percentile, quality bar, cost limit, platform, and where and when the baseline was measured.
4. **Where the time goes**.
5. **What was tried**, and what happened with each option.
6. **What's left, and the next step**.

The onboarding assistant had no timing logs, so the first section reads "not measured yet". Its timed runs measure the current setup beside each change.